Lena coordinates a pilot program with 240 employees. She downloads the whole company's Claude costs and trims them in a spreadsheet, and she'd rather request only the pilot's share.

The Claude API's legacy `GET /v1/organizations/analytics/cost_report` endpoint (Claude Enterprise plan, `read:analytics` scope) narrows results at request time. `user_ids[]` selects users by tagged user ID, `slack_channel_ids[]` keeps usage originating from specific Slack channels, and `models[]` limits the models, with all models included by default.

```
GET /v1/organizations/analytics/cost_report?starting_at=2026-03-01T00:00:00Z&user_ids[]=<tagged user ID>&user_ids[]=<tagged user ID>
```

Every array parameter of this endpoint, `group_by[]` included, accepts at most 100 items. Lena's 240 IDs therefore need three requests, whose results she adds together. Anyone building a new integration should use `GET /v1/organizations/analytics/cost` instead.